**Troubleshooting: the History page seems to be missing from Claude Organization settings**

*Symptom.* On a Claude Team or Enterprise plan, you open Organization settings to look at the History page and find no menu entry with that name.

*Check which menu you have.* Organization settings is getting a new menu on these plans, and the position of the search box identifies it. A search box at the top of the page means that you have the new menu. A search box inside the menu means that you do not, and the steps below do not apply.

*Likely cause.* The new menu gives History a different name. For organizations that have this page, it is now called Billing history, and it belongs to the Spend section, the same group that holds Billing and Usage.

*Fix.* Select the name Spend in the menu so that its pages appear, and then choose Billing history. You can also use Search at the top of the page, which finds a setting by name. Pressing Cmd+K opens Search on most pages, and the Windows shortcut is Ctrl+K. On a page where the shortcut does nothing, use the search box directly.

*If Billing history still does not appear.* Two conditions can explain it. Your organization may not have a History page, in which case there was nothing to rename. The page may also be one that you could not see earlier, because the new menu shows each person only the pages that they had before.